1Password Developer Tools is a plugin listed in the Claude marketplace, at claude.com/marketplace/plugins/1password. According to its listing, the plugin keeps secrets, API keys and tokens out of committed .env files. It does this by importing those files and mounting them as 1Password Developer Environments, so the values are managed in an Environment and do not have to be written into a file that gets committed.